Cafés order from a wholesale bakery through an assistant that both answers questions and submits orders. Its developer is unsure what to do when a reply runs out of room: show it, or throw it away?

For the streaming tool runner in the Claude TypeScript SDK (beta, `client.beta.messages.toolRunner`), the answer depends on what the turn contains. When `max_tokens` cuts off a plain text answer, the loop just ends, and the runner returns the truncated text as the final message. When the cut-off turn carries a tool call, it must be stopped so that the order tool does not run on incomplete input, which can still pass schema validation. `@anthropic-ai/sdk` releases before 0.121.0 run that turn's tools anyway.

```typescript
for await (const messageStream of runner) {
  const message = await messageStream.finalMessage();
  const hasToolUse = message.content.some((b) => b.type === "tool_use");
  if (hasToolUse && message.stop_reason !== "tool_use" && message.stop_reason !== "pause_turn") {
    throw new Error("order call was cut off");
  }
}
```

The `hasToolUse` test lets a shortened text answer through and blocks a partial order.